**Upload format for `validate_archive`**

`validate_archive`, a marketplace validation endpoint in the Claude Enterprise Plugins API, expects `multipart/form-data` containing exactly one part named `archive`, sent as a file part with a file name. No other form field is accepted. The file must be a `.zip` of the marketplace directory, 32 MB or smaller, compressed with DEFLATE or STORE only. Its contents may sit at the root or inside one wrapping folder. In the Python SDK:

```python
client = anthropic.Anthropic()

with open("marketplace.zip", "rb") as archive:
    report = client.organization.plugin_marketplaces.validate_archive(archive=archive)
```